A caterer is standing in a client's kitchen with a handwritten guest list and only her phone. She wants Claude to read the list and compare it with a menu document stored on the device.

Both Claude for iOS and Claude for Android handle this through the "+" button. Tapping "+" offers three choices: "Camera," "Photos," or "Files." She can pick "Camera" for the paper list in front of her, "Photos" if she already took the picture, and "Files" for the menu document.

One label can differ. Some versions of Claude for iOS show "Add files" in place of "Files," so an iPhone user who doesn't see "Files" should look for that wording.